**A restart dialog that appears immediately**

Farid is bringing a branch office's computers under device management. People there set up Claude Desktop themselves, and he expected a grace period before anyone was asked to restart. Instead, an accountant saw the restart dialog as soon as the profile arrived.

Claude Desktop v3.1623.0 (2026-10-20) made this change for third-party (3P) deployments. It applies when three conditions meet: the device-management profile sets more than the app-behavior keys, the profile is applying for the first time, and the app is running on a user's own saved configuration. In that case the dialog appears right away, not after the time in `relaunchEnforcementHours`.

Since that setting does not delay this first dialog, Farid tells the remaining staff in advance and pushes the profile outside busy hours.